Adding a host to a vault credential in Claude Managed Agents does not open network access to that host. It only marks requests to it as ones that use the secret. Reachability is decided at the environment level, so the environment must be `unrestricted` or include the host in its `allowed_hosts`. The reverse gap also breaks things: a reachable domain that the credential doesn't cover still means a failed secret-substituted request. List the domain in the environment and in the `environment_variable` credential's `networking.allowed_hosts`.